A data engineer keeps discovering, after a merge, that a small code change affected database queries further down the line. She would like an automated reviewer that catches this, but her manager assumes it would take most of a year to build.

One team at CircleCI built such a tool, as described in the CircleCI case study on claude.com alongside the company's adoption of Claude Code. It is an AI-powered pull request (PR) review system that does four things: it scans for code issues, analyzes downstream SQL dependencies, flags query optimizations and generates impact summaries. The system deployed in weeks rather than the multiple quarters it would previously have required. The case study counts it among CircleCI's multi-quarter internal projects completed in weeks with Claude.